**payroll-prep: what Claude reports when a clock-out is missing**

The payroll-prep skill in Anthropic's Small Business plugin gives Claude a three-part response for a timesheet entry that has a clock-in but no clock-out. Claude reports the hours as unknown, leaves that shift out of the employee's gross pay entirely, and asks the owner what the person actually worked. The skill's model output reads:

```
Marcus, Thursday 3/12: clocked in 6:40 AM, no clock-out.
Hours unknown — his gross below excludes that shift entirely.
What did he actually work?
```